**`withoutHeader` and `withHeader` in a PHP middleware**

`withoutHeader('Authorization')` followed by `withHeader('X-Api-Key', $apiKey)` moves the Claude API key back to its old header in the Anthropic PHP SDK for API version `2026-10-21`. Wrap the calls in a middleware when a proxy reads `X-Api-Key`:

```php
use Anthropic\Client;
use Psr\Http\Message\RequestInterface;
use Psr\Http\Message\ResponseInterface;

$sendXApiKey = fn (RequestInterface $request, callable $next): ResponseInterface => $next(
    $request->withoutHeader('Authorization')->withHeader('X-Api-Key', $apiKey)
);

$client = new Client(apiKey: $apiKey, requestOptions: ['middleware' => [$sendXApiKey]]);
```

Do not use the client's `extraHeaders` for this. A request with its own `extraHeaders` replaces the client's, and every endpoint under `$client->beta` that needs a beta header has them.